An engineering student saw a classmate from another school use a Claude feature that never appeared in his own university account. He cleared his browser cache twice and considered reinstalling everything. The likelier explanation lies in how Claude for Education works. In a Claude for Education account, the university's organization decides which Claude services and features a user can access, and it may choose to limit certain functionality. Two students at different universities can therefore see different things, and a missing feature can reflect his university's choice rather than a fault on his device. The practical step is to ask the university's administrator or administrators whether the feature is available to him, since Anthropic encourages Claude for Education users to send account questions there.